**Finding rules by tool name, and thinking on by default**

Filtering permission rules by tool name in Claude Code is done by pressing `/` within the `/permissions` command, which gained search for this purpose. For the Opus 4.5 model, thinking mode was switched on by default in that same update, and its configuration was relocated to `/config`. These changes make up most of the changelog entry for Claude Code 2.0.67.